The `sql-queries` skill, found in the data plugin of Anthropic's knowledge-work-plugins repository, gives four performance tips for Databricks SQL. The first is to use Delta Lake's `OPTIMIZE` and `ZORDER` for query performance. The second is to leverage the Photon engine for compute-intensive queries. Third, `CACHE TABLE` is recommended for frequently accessed datasets. The last tip is to partition by low-cardinality date columns, meaning date columns with few distinct values.